Agronomists at a seed company chat with an assistant that sometimes has to compare results from hundreds of field trials. The developer fears the assistant will be tied up until the comparison ends, so he has sketched a prompt telling it to stall and keep its turn open.

Stalling is unnecessary with dynamic workflows in Claude Managed Agents (beta). The agent writes a workflow, a program that runs many agents in phases, and the server executes it in the background as a workflow run. The agent that started the run is free to take up other work or simply end its turn, and the run keeps going either way. The developer can follow the run by its phases and read each of its threads.

He sets `multiagent` to `{"type": "multiagent_20261001", "workflows": {"type": "enabled"}}`, a type unavailable on Amazon Bedrock, says in `system` when to start a run, and budgets the session.